**`managed-agents/` app quickstarts**

Under `managed-agents/` in Anthropic's `anthropics/claude-quickstarts` GitHub repository are three app quickstarts for Claude Managed Agents (beta). Each is a complete, runnable application that pairs Managed Agents with a popular chat framework:

- `managed-agents/chat-sdk` uses Vercel's Chat SDK.
- `managed-agents/assistant-ui` uses assistant-ui.
- `managed-agents/copilot-kit-ag-ui` uses CopilotKit with AG-UI.

The applications are a research analyst, a spreadsheet analyst, and a personal finance assistant, in that order.